**Getting a Skill-generated document onto your machine**

A developer who asks Claude for a spreadsheet, slide deck or PDF through a Skill receives an identifier in the response and needs a second step to obtain the file's content. The file is made while code executes, each created file is reported by its own ID, and the content then has to be fetched before it can be saved locally or processed further. The Claude Skills Cookbook in the anthropics/claude-cookbooks repository says this fetch must go through the Files API, using the `file_id` attribute that the response supplies.

```python
file_content = client.files.download(file_id=file_id)
```